**Q: I'm new to plugins. The PandaDoc one for Claude lists something called SessionStart below its skills. What is that?**

SessionStart is an additional component included in the PandaDoc plugin on the Claude marketplace. The listing describes it in one line: "Runs when a session starts". It appears under "What's included", set apart from the plugin's seven skills, which are ready-made components for tasks like tracking signers or reporting on renewals and have names such as `pandadoc-engagement-tracker` and `pandadoc-renewal-radar`. SessionStart is described by its timing, the start of a session, while each skill is described by the job it does.